**Who holds a paused turn?**

A response that stops at `max_tokens`, at the server timeout, or with `pause_turn` is unfinished work. Resumable Messages, a beta feature of the Messages API, can pause such a turn and give the client a resumption token. The client later sends the complete content blocks back with that token, and Claude picks up where it stopped.

Between the two requests, the token sits with the client. That arrangement explains how the feature relates to zero data retention (ZDR). Resumable Messages are ZDR-eligible, and under ZDR the pause brings no extra retention, because you are the one holding the token.

Possession of the token doesn't give access to its contents. The token is opaque, so neither your application nor any other holder can read the output inside it. Code that wants to display partial output reads it from `incomplete_content` or from the stream events instead, unless the stop was a `refusal`.

The eligibility has two boundaries. The first concerns models: whatever data retention requirements a particular model has remain in force when resumption is turned on. The second concerns neighboring features. Message threads and Message Batches fall outside ZDR, and that holds equally when Resumable Messages are used with them and when they aren't. Adding resumption to a batch or a thread therefore leaves its ZDR status unchanged.